Delegation, as Claude Academy's AI Fluency for Scientists (beta) course defines it, is making a good decision about how a piece of work is divided between a scientist and an AI. For each piece of work, the scientist chooses which parts stay with them and which parts the AI does. The course is explicit that working with AI does not mean handing over the whole job.